**If I schedule `/optimization-review` from Windsor.ai for Paid Media, won't it start editing my campaigns while I'm away?**

It won't. In Windsor.ai for Paid Media, a plugin in the Claude marketplace, `/optimization-review` is a read-only review of every connected ad account. Its output ends in a numbered list of proposed changes, and those remain proposals. Windsor.ai's listing describes the command as "safe to run as a scheduled task because it never applies anything". That sets it apart from the plugin's `/wasted-spend` command, which does fix non-converting spend once you approve.